For a team that runs Kubernetes and wants an MCP tunnel on Claude Platform to reach MCP servers in its private network, the tunnel stack has to be installed on the cluster. That stack runs inside the network and connects using the tunnel token. Anthropic supplies a Helm chart for this installation. A team deploying to a single host uses Docker Compose instead. MCP tunnels are a research preview feature, and trying them requires requesting access.